A beekeeping supplier's help bot reuses one stored product catalog across many questions. It runs on Claude Haiku 5.5 today, and the developer is pricing that reuse in case a premium tier moves to a larger model.

Reusing stored prompt content is a cache read under prompt caching. On Claude Haiku 5.5, a read costs $0.01 per million tokens for prompts up to 100,000 tokens and $0.05 per million tokens for longer prompts, which is 10% of the base input price in each tier.

The percentage varies by model. Claude Opus 5.6, Claude Opus 5.5, Claude Sonnet 5.6, and Claude Sonnet 5.5 charge 5% of base input. Claude Fable 5.2, Claude Mythos 5.2, Claude Fable 5.1, and Claude Mythos 5.1 charge 2.5%. A premium tier on Claude Sonnet 5.6, whose base input is $2 per million tokens, would pay $0.10 per million for reads.